`demand-draft`, `subpoena-triage`, `matter-intake`, `chronology` and `claim-chart` are skills in the litigation-legal plugin (GitHub repository anthropics/claude-for-legal) that can ask which side the user represents on a particular matter. They do so for users who said during setup that they represent both plaintiffs and defendants, or that it varies by matter. In that case the cold-start interview captures the default, and these five skills ask per matter when the side changes the output.